**Fast eval passes without false zeros**

When rate-limit quota is shared, a burst from another user can end up as zero-scored cases in an eval of a Claude-powered app. That happens if the runner is highly parallel and retries in a hot loop with no backoff. Speed still matters, since a hill-climbing round cannot finish before its pass does. The `/claude-api hillclimb` workflow therefore pairs two things: retries that back off with jitter, and, provided those are in place, runner concurrency pushed up to the rate limit.